The screening criterion you most hope is working is the one to test against your own numbers. A prompt such as "Is the case study a real signal or are we seeing what we want to see?" puts a favored interview step under scrutiny. Real exports tend to be untidy, and the answer needs to respect that. Claude Opus 5.5 suits this check because it goes through large files and datasets before it replies and does not oversimplify messy figures.